**Q: I want to use my work Microsoft login with Claude. Who has to do what before I can connect it?**

For a work or school account, your organization sets up Claude's Microsoft 365 connector before you connect. Up to two roles are involved:

* **On Team and Enterprise plans**, an Owner or Primary Owner adds the connector in Claude.
* **On every plan**, a Microsoft Entra Global Administrator approves it for your Microsoft organization.

The Entra approval applies even if you are on Free, Pro, Max, or Ultra. Having an individual Claude plan removes the Owner step, but a work or school account still needs the Global Administrator's approval on the Microsoft side. Once setup is done, you connect your own account from the Connectors directory in claude.ai.